`stop_reason: "refusal"` on a Claude API response signals that Claude declined for safety reasons. Such a response includes `stop_details`, an object holding structured information about the refusal, with a `category` field and an `explanation` field. The Python SDK pattern confirms both the stop reason and the presence of the object before reading either one:

```python
if response.stop_reason == "refusal" and response.stop_details:
    print(f"Category: {response.stop_details.category}")
    print(f"Explanation: {response.stop_details.explanation}")
```

The category can be `None`, so code that branches on it should allow for a missing value.